A developer is drawing the architecture diagram for an assistant that uploads recipe photos to a publishing site and downloads layout files. She needs to know which arrows end at her servers and which reach Anthropic.

The browser use tool (`browser_toolset_20260801`) divides the data clearly. Her application runs the browser, so the browser session, the downloads, and the uploaded files remain in her environment. What she returns to Claude crosses over: screenshots, page text, and tab state become part of the API request content. That content falls under the standard retention policy, or under the organization's zero data retention (ZDR) arrangement when one exists. The tool is ZDR eligible, with restrictions applying to Covered Models. On her diagram, a downloaded layout file stays local, while a screenshot showing that layout travels to the API once her code returns it in a tool result.